Giving outside users no way to prompt Claude for open-ended responses doesn't bring a product under Anthropic's data retention exemption for Covered Models, the models that require data retention. Such a product isn't a promptable offering, yet it is excluded just as a promptable offering is, because outsiders use it. The setting that it counts under is applied to the product's organization in the Finish setup step of the Enterprise Frontier Safeguards (beta) application, can't be undone by you afterward, and is called **Customer use**.